Sometimes the author of an Agent Skill on Claude Platform wants Claude to study complex logic in a bundled script, and more often the author wants the script's output. Each goal has its own phrasing. To have Claude learn how fields are extracted, the instruction says "See `analyze_form.py` for the field extraction algorithm", which asks for reading as reference. To have the fields actually extracted, it says "Run `analyze_form.py` to extract fields", which asks for execution. The instructions should leave no doubt about the intended use.